The longest roster of models with a selectable inference geography has 18 entries, against 17 for Claude Models on Google Cloud (Anthropic managed) and 14 for Claude Platform on AWS. It is the same whether the work goes through the Messages API or Claude Managed Agents, and it alone contains Claude Mythos Preview. That roster is the data residency list of the first-party Claude API, where `inference_geo` sets the geography for inference.